**Adding a Linked billing TXT record five weeks late**

A TXT record first shown five weeks ago no longer proves a Linked billing app's domain, because the clock starts when the Claude Console first displays the record and runs for 30 days. In this situation **Check** says that the record has expired. The domain's DNS needs a fresh record, which the Console issues through **Get a new record**. This applies in the Claude Platform OAuth beta.